**Q: Is Anthropic's Enterprise Frontier Safeguards generally available, and which terms govern it?**

It isn't generally available yet: Enterprise Frontier Safeguards (EFS) is in beta. EFS is the Zero Data Retention offering for eligible organizations that use Claude's most capable models, with Sealed Safety Data written to storage the customer owns.

You use EFS under your organization's agreement with Anthropic. That agreement can include the Internal use only terms, the Commercial Terms of Service (https://www.anthropic.com/legal/commercial-terms), and the Service Specific Terms (https://www.anthropic.com/legal/service-specific-terms). Those are the documents to pass to whoever reviews contracts on your side.